**`run_evaluation`**

`run_evaluation` is the method of the Python `PromptEvaluator` class, from Claude Academy's "Claude with Amazon Bedrock" course, that compares a prompt's output against expected criteria. The call passes the function that runs the prompt (`run_prompt_function`), the file of test cases (`dataset_file`) and additional grading guidance (`extra_criteria`):

```python
results = evaluator.run_evaluation(
    run_prompt_function=run_prompt,
    dataset_file="dataset.json",
    extra_criteria="""
    The output should include:
    - Daily caloric total
    - Macronutrient breakdown
    - Meals with exact foods, portions, and timing
    """
)
```